**Quoting `${CLAUDE_PLUGIN_ROOT}` in Claude Code plugin hooks**

`${CLAUDE_PLUGIN_ROOT}` is the variable a Claude Code plugin uses to write paths inside the plugin. Left unquoted in a hook's shell-form command, it lets the plugin's path get cut off at a space, and the shortened path shows up in the hook's error or blocking message. Wrap the variable in double quotes, as in `"${CLAUDE_PLUGIN_ROOT}"`, or switch the hook to exec form. To find the unquoted variable, validate the plugin's directory and look for the quoting warning:

```shell
claude plugin validate <plugin-directory>
```